Two products come out of one small software shop. The first is a scheduling assistant sold to forty yoga studios, each with its own Notion workspace. The second is an internal agent that summarises the shop's support tickets under a single company account. The developer asks how to organise the logins for each.

Claude Managed Agents supports both layouts. A vault, the store where Anthropic manages credentials for an application, can be created one per tenant or user, or as one shared vault, depending on the application's model.

For the studios, she calls `client.beta.vaults.create(...)` once per studio, adds that studio's Notion credential with `client.beta.vaults.credentials.create(...)`, and passes the matching ID in `vault_ids: ["vlt_..."]` at session creation. For the ticket agent, she creates a single vault and references that same ID from every session.